Claude Desktop versions older than 19.28495.0 read a renamed setting only under its old name, such as `coworkEgressAllowedHosts` instead of `allowedEgressHosts`. For that reason, the old and the new entry need identical values in a third-party (3P) deployment. Since v19.56994.1 (2026-12-22), both names have been written into the policy templates and into the macOS and Windows exports from the Setup window.